**A sample async tools event stream**

The event stream below is one possible sequence in a Claude Managed Agents (beta) session with async tools, after a request for a deploy. `E1` is the ID of the call's event, and the client sends both `user` events.

```text
agent.custom_tool_use      E1, deploy
session.status_idle        requires_action, event_ids: [E1]
session.status_running
user.message               "While that runs, draft the release note."
agent.message              the draft
session.status_idle        requires_action, event_ids: [E1]
session.status_running
user.custom_tool_result    E1
agent.message              the outcome of the deploy
session.status_idle        end_turn
```

Different orders are equally valid, so client code must not depend on the reply preceding the result.